# How to create a Claude Managed Agents agent on Amazon Bedrock

An agent is a stored configuration (a model, a prompt and tools) that sessions run. On Amazon Bedrock, the beta Create Agent endpoint of Claude Managed Agents stores one.

**Step 1: Sign in as an IAM role.** The request has to carry a role, and only a caller that signs in as an IAM role can send one. No other kind of caller can create an agent.

**Step 2: Address the request.** Send `POST /anthropic/v1/agents`. The `anthropic-version` and `anthropic-beta` headers are both optional.

**Step 3: Fill in the three required fields.** These are `execution_identity`, `model` and `name`.

```json
{
  "execution_identity": {"type": "aws_role", "role_arn": "<role ARN>"},
  "model": "us.anthropic.claude-sonnet-5-5",
  "name": "Release notes writer",
  "system": "You draft release notes from merged changes.",
  "metadata": {"team": "docs"}
}
```

Leaving the role out, or sending an empty one, gets a 400 error from Amazon Bedrock. The `model` value is an inference profile ID, and its prefix (such as `us.`, `eu.` or `global.`) decides where the model runs. You can send the ID as a plain string, as above, or as `id` inside an object, where it may be 1 to 256 characters long.

**Step 4: Add optional fields within their limits.** The fields `description`, `mcp_servers`, `metadata`, `multiagent`, `skills` and `system` can all be omitted. The text fields have these bounds:

- `name` holds 1 to 256 characters.
- `description` holds up to 2048 characters.
- `system`, the system prompt, holds up to 100,000 characters.
- `metadata` holds up to 16 key-value pairs, with keys up to 64 characters and values up to 512 characters.